**Two routes to the tasks in an Asana project**

A caller who wants the tasks of one Asana project has two REST API routes that give identical rows, per Anthropic's asana-api skill in the claude-tag-plugins repository:

```
GET /tasks?project=
GET /projects/{project_gid}/tasks
```

The skill's reference marks the second route as offset-paginated. Status updates that were posted on the project are read through a separate call, which is `GET /projects/{project_gid}/project_statuses`.